**Do I have to start my MCP server in a separate terminal before my Python client can connect to it?**

No, not for a stdio server. In the Model Context Protocol (MCP) Python SDK, you describe the command that starts the server with `StdioServerParameters` and pass that object to `Client`. `Client` launches the server as a subprocess, talks to it over stdio, and agrees a protocol version with it.

```python
from mcp import Client, StdioServerParameters

async def list_tool_names(server_command: list[str]):
    server_params = StdioServerParameters(command=server_command[0], args=server_command[1:])
    async with Client(server_params, mode="auto") as client:
        response = await client.list_tools()
        return [tool.name for tool in response.tools]
```

Here `server_command` is a list holding the command followed by its arguments. The Python "Build an MCP client" tutorial, which uses this pattern, requires Python 3.11 or higher and MCP Python SDK 2.4.0 or higher.